**Does Adspirer Search Ads write the ads themselves, or is copy still on me? And will it tell me when something looks like my decision?**

It writes them. According to its Claude marketplace listing, Adspirer Search Ads writes responsive search ad copy and also refreshes it, so the text is revisited after the first draft. On your second question, the listing says the plugin flags anything that needs a human call. It names a related check as well: Adspirer audits conversion tracking, the setup that records when an ad leads to a desired action, and its tool list includes `audit_conversion_tracking`. The plugin is a paid search agent for Google Ads and Microsoft Advertising (Bing Ads).